**Bugs visible only across two requests**

Inspect a single Claude API request and everything can look right, even though the prompt cache misses on the following call. The defect exists only in the relation between two requests. A value might be consistent throughout one body and different in the next, a dependency might shuffle keys or fields, or serialization might not be deterministic. Reading the source code rarely reveals these, so the tool for the job is a diff of consecutive logged payloads.